Cost per completed task is the unit in which spend on the Claude API should be optimized. It measures what a project pays to get one job finished, as opposed to the price of each token sent or received. Because a task only counts once it is done, the measure forces cost and output quality to be read together in every judgment, whether the decision concerns caching, effort or which Claude model to call. Cost per token is not the optimization target.